Diego builds a mobile app and brings a second folder, his company's shared design library, into his Claude Code session. The library has written instructions, yet they are missing from the context.

He added the folder with `--add-dir`, and its instructions are in `AGENTS.md`. Under Claude Code's agents-md mod, the built-in plugin that loads `AGENTS.md` as project instructions, `--add-dir` directories contribute no `AGENTS.md`. The engine can load those directories' `CLAUDE.md`, so that is the file name with a route into the session.

An added directory's `CLAUDE.md` does not count as the project's own, so it would not make the default mode, `claude-md-or-agents-md`, stand down for Diego's app. The `--add-dir` gap also exists in `claude-md-and-agents-md`; the mod's README describes it as a loader fact that plugin events cannot reach today.